**Q: I turned on Claude in Chrome in the desktop app's settings, but new chats still don't use my browser. Bug?**

That is expected behavior. The connector is disabled by default in chats, so you have to enable it manually for each conversation from the "Connectors" drop-down.

The setup in Claude Desktop only adds Claude in Chrome, the extension that lets Claude act on websites, to that drop-down. To confirm you finished it:

1. Click your initials in the lower left corner and select "Settings."
2. Find Claude in Chrome in the list and click "Configure."
3. Toggle the connector on, then download and install the extension if you haven't already.

Claude in Chrome requires a paid plan: Pro, Max, Ultra, Team, or Enterprise.